# Security briefing: the VPC Service Controls ingress rule for Claude Tag's BigQuery connector

This briefing is for the owner of a VPC Service Controls perimeter who has been asked to admit Claude Tag's BigQuery queries.

**Why the request arrives.** Claude Tag queries BigQuery as a service account created for Claude. When the project holding the data is inside the perimeter, those queries fail with `Request is prohibited by organization's policy`, with a `vpcServiceControlsUniqueIdentifier` in the error details, until an ingress rule admits that service account.

**What the rule contains.** Its identity is the service account created for Claude. Its source is any source, expressed as an access level of `*`. Its target is the BigQuery API, `bigquery.googleapis.com`, on the project inside the perimeter. Having Claude rerun the failed query and return results confirms that the rule works.

**What the rule permits.** Requests authenticated as Claude's service account may cross the perimeter, solely to reach BigQuery in the project the rule names. The rule hands over no data. The roles granted to the service account on datasets continue to determine which datasets Claude can read, so those grants should be kept narrow.

**What risk it introduces.** With the rule in place, the perimeter no longer stops a leaked key for this service account, since a request signed in with any of the account's valid keys passes from any source.

**How to reduce that risk.** After the connection works, delete the key file that Google Cloud downloaded to the admin's machine when the key was created. Do not create more keys for the service account. The uploaded key is held by Agent Proxy, and Claude never sees it.